Before Claude can ask an application to look something up, the Messages API has to be told what the lookup is called, what it does and what input it takes. For a knowledge base search that returns citable `search_result` blocks, the input is one required string, `query`. Those three pieces are a custom tool's `name`, `description` and `input_schema`. In Python:

```python
knowledge_base_tool = {
    "name": "search_knowledge_base",
    "description": "Search the company knowledge base for information",
    "input_schema": {
        "type": "object",
        "properties": {"query": {"type": "string", "description": "The search query"}},
        "required": ["query"],
    },
}
```

The dictionary is then passed to `client.messages.create` as `tools=[knowledge_base_tool]`.